An editor on a research desk is checking whether a draft spends too little on the executives and too much on customers. The draft was produced with the initiating-coverage skill from Anthropic's financial-services repository, whose Task 1 (Company Research) output template gives every section a word range, so she can compare counts directly.

Company Overview, Company History and Industry Overview each target 800-1,200 words. Management Team is the longest at 1,000-1,400. Products & Services and Competitive Landscape each run 700-1,000. Customers & Go-to-Market and Market Opportunity are the shortest, at 500-700 each. Risk Assessment takes 600-900.

The template prints each range beside its heading, for example `3. MANAGEMENT TEAM (1,000-1,400 words)`. The skill's quality standards say each section must meet its minimum word count, so a management section of 700 words would fall short.